Kipp Bodnar, Chief Marketing Officer at HubSpot, singled out taste when he described his view of Claude. "One of the things we love about Claude is that it has really good taste, and marketing's all about taste," he said in Anthropic's HubSpot case study. Speaking of the Claude models in general rather than one version, he added that they have always been very strong at writing, whether code or prose.